A marina's berth-inquiry responder on Azure Kubernetes Service (AKS) fetches one Microsoft Entra token at startup and stores it in a global variable. For the Claude API's Workload Identity Federation, the Anthropic Python SDK takes a function instead, and calls it again for each refresh.

```python
import os
from pathlib import Path
import requests

def fetch_entra_token_via_federation() -> str:
    federated_token = Path(os.environ["AZURE_FEDERATED_TOKEN_FILE"]).read_text()
    response = requests.post(
        f"https://login.microsoftonline.com/{os.environ['AZURE_TENANT_ID']}/oauth2/v2.0/token",
        data={
            "client_id": os.environ["AZURE_CLIENT_ID"],
            "grant_type": "client_credentials",
            "scope": "api://<APP_ID>/.default",
            "client_assertion_type": "urn:ietf:params:oauth:client-assertion-type:jwt-bearer",
            "client_assertion": federated_token,
        },
        timeout=5,
    )
    response.raise_for_status()
    return response.json()["access_token"]
```

Pass it to `WorkloadIdentityCredentials` without parentheses: `identity_token_provider=fetch_entra_token_via_federation`. Every run rereads the projected token file and requests an Entra token. `<APP_ID>` is the Claude API audience app registration's client ID.

Other SDKs name the option `identityTokenProvider` (TypeScript), `identityProvider` (PHP), `IdentityTokenProvider` (C#), `option.WithFederationTokenProvider()` (Go), `IdentityTokenConfig` (Java) and `.identity_token()` (Rust). The repeat call on refresh applies where that option takes a token provider.